**Update lag of `/analytics/usage` and `/analytics/cost`**

`/v1/organizations/analytics/usage` and `/v1/organizations/analytics/cost`, the endpoints of Claude's beta Usage and Cost Analytics API, typically refresh within 4 hours of the usage they describe, and the delay can reach 24 hours. Reported values may change afterward, and no fixed date makes a month final. For comparison, the legacy Usage and Cost API typically shows usage within about 30 minutes and provides cost data daily.